Priya coordinates social media for a language school. On her list are a reel that needs on-screen words, a clip where each word should light up as it is spoken, and a Spanish video in the school's colors. She asks whether these are three separate jobs.

The auto-subtitle reference in the quickdesign skill (anthropics/claude-plugins-community repository) covers all of them with one post-production command, `quickdesign video subtitle`. It says to add subtitles after generation whenever the user wants any of these:

- Burned-in captions on a UGC (user-generated content) reel, TikTok or Reels content
- Karaoke-style word-by-word highlights
- Multi-language transcription with custom font or color styling
- Text overlay that matches the spoken audio

The reason is that the command's endpoint transcribes the generated audio with real speech recognition, so each of Priya's videos gets text taken from its own soundtrack.